**Haiku subagents or just turning effort down: did Anthropic see a real difference for coding agents?**

Claude Haiku 5.5 subagents proved to be an alternative to lowering effort, not an improvement on it. The test used an internal coding benchmark on Claude Managed Agents, with Claude Opus 5.5 at `medium` effort and a short delegation prompt. Adding the subagents cut cost per attempt by 32% and lowered the pass rate by about 4 percentage points, with a 95% interval of 1.3 to 7.1.

Running Claude Opus 5.5 without subagents on a mix of `low` and `medium` effort would give about that result at that cost. Run the lower-effort comparison first, before you commit to Claude Haiku 5.5 subagents for coding tasks.